**What `check-mail` shows, and what it leaves to the server log**

`check-mail` displays the mail-related settings errors of a self-hosted Claude Managed Agents server, such as `the server answered 535` or `the server does not offer the upgrade`. The same messages are written to the server log, which is also where the `console.url` errors appear. Seeing an error and editing the setting isn't the last step: once the fix is made, the server has to be restarted.